**How the Anthropic Go SDK represents a Claude API response**

The Anthropic Go SDK (`github.com/anthropics/anthropic-sdk-go/v2`) decodes Claude API responses into structs whose fields are plain values. A string property is a `string` and a number is an `int`, with no pointer or wrapper type around it. A plain value cannot show whether the API sent it, so every response struct carries an extra field named `JSON` that holds one `respjson.Field` of metadata per property. This illustrative struct shows the layout:

```go
type Animal struct {
	Name   string `json:"name" api:"nullable"`
	Owners int    `json:"owners"`
	Age    int    `json:"age"`
	JSON   struct {
		Name        respjson.Field
		Owners      respjson.Field
		Age         respjson.Field
		ExtraFields map[string]respjson.Field
	} `json:"-"`
}
```

Two methods on `respjson.Field` answer different questions. `.Valid()` reports whether the value is usable. It is true when three conditions all hold: the property was in the response, it was not `null`, and unmarshaling succeeded. When it is false, the ordinary field contains its zero value, such as `""` for `Name` or `0` for `Age`.

`.Raw()` returns the property's raw JSON, which separates two cases that `.Valid()` treats alike. An explicit `null` comes back as `"null"`, the value of `respjson.Null`. An absent property comes back as `""`, the value of `respjson.Omitted`. A number such as 1 comes back as `"1"`.

The last member, `ExtraFields`, collects response properties for which the struct has no field. It gives access to API features that the SDK does not yet include, for example through `res.JSON.ExtraFields["my_unexpected_field"].Raw()`, where `res` is the response struct.